An organization's delivery history in source control and tickets already provides the baseline for judging what Claude Code changes, according to Anthropic's October 27, 2026 article on Claude Code on Google Cloud. Review speed, cycle time and throughput are set against that history, and specific bodies of work are also assessed qualitatively. Anthropic's name for this group of measurements of engineering outcomes is impact metrics.